To get Claude Code Remote Control (continuing a local session from another device) working after the error "Remote Control requires feature-flag evaluation", first note the variable that the message names. If it is `DISABLE_GROWTHBOOK`, `CLAUDE_CODE_DISABLE_FEATURE_FLAGS` or `CLAUDE_CODE_DISABLE_NONESSENTIAL_TRAFFIC`, it has to be unset. There are two places to look for it: the shell environment, and the `env` block inside a `settings.json` file. Remove it from whichever place sets it.